The method being called tells a Rust developer which `use` line to write for Claude Managed Agents (beta). Each resource keeps its types in a module with the same name as its accessor under `client.beta()`. Code that calls `client.beta().vaults()` therefore imports from `anthropic::types::beta::vaults`. Guessing the individual struct names is a mistake; the crate's source code and its `api.md` give them exactly.

```rust
// Used with client.beta().environments()
use anthropic::types::beta::environments::EnvironmentCreateParams;
```